Two tickets sit in the backlog of a furniture-assembly helper built in Go on the Claude API. One asks to send a plain number where a request struct normally goes. The other asks to resend requests saved earlier as JSON. The developer wonders whether one tool should cover both.

The Anthropic Go SDK has a better fit for each. The generic function `param.Override[T](any)` is the general way to send a custom value instead of a struct, shown here with the placeholder type `FooParams`:

```go
custom := param.Override[anthropic.FooParams](12) // a number instead of an object
```

For restoring parameters from raw JSON, `param.SetJSON`, available since SDK v1.20.0, is preferred. It needs no type parameter, and it makes the round-trip intent explicit:

```go
param.SetJSON(b, &params) // b: stored JSON, params: anthropic.MessageNewParams
```

Once attached, that JSON replaces the body fields of a `MessageNewParams` on sending, even if the code changes one.